Yuki tried to start a Claude Code cloud session one morning and it would not be created. A teammate, Ben, hit a different wall: a GitHub error that only suggested installing the app. Claude Code 2.1.273, released September 15, 2026, made both errors more specific. When a cloud session couldn't be created because the Claude login had expired or been revoked, the error told the user to run `/login`, which was Yuki's next step:

```
/login
```

For cloud-session GitHub errors caused by an IP allow list, a suspended app installation or SAML single sign-on, the message showed that cause in place of the generic install hint, so Ben could see which one applied.